A warehouse shift scheduler written in Go is still pinned to an older Claude model, one from before Opus 4.6 and Sonnet 4.6. The developer wants the model to reason through staffing conflicts before proposing a roster.

Older Claude models enable thinking, Claude's internal reasoning, with a token budget. The Anthropic Go SDK supplies the helper `anthropic.ThinkingConfigParamOfEnabled(N)`, and N has two limits: it must be at least 1024, and it must be less than `MaxTokens`. These fields of `anthropic.MessageNewParams` satisfy both:

```go
MaxTokens: 16000,
Thinking:  anthropic.ThinkingConfigParamOfEnabled(4096),
```

A budget of 500 would be under the minimum, and 16000 would not be below `MaxTokens`. The helper matters at upgrade time too. It is deprecated on Opus 4.6 and Sonnet 4.6, and returns a 400 on Fable 5/5.1/5.2, Mythos 5/5.1/5.2, Opus 4.7+ and Sonnet 5+.